Updating records, managing CTAs, logging activities and building success plans are actions Claude can carry out in Gainsight with write-back, so the results are written into Gainsight rather than staying only in the conversation. That is the description given by the Claude marketplace listing for the direct connection between Claude and Gainsight CS, published under the name Gainsight (CS).